The `read_only` access setting for a memory store protects the version that Anthropic hosts. In a self-hosted Claude Managed Agents session (beta), it keeps uploads from reaching that store. It offers no equivalent protection for the working copy that your worker places in the sandbox. Three kinds of code can still modify those local files: commands the agent runs through the `bash` tool, custom tools you serve from the sandbox, and MCP servers you serve from the sandbox. Those custom tools and MCP servers run with the worker's permissions.